# Connecting MCP servers to an agent on Amazon Bedrock

MCP (Model Context Protocol) servers supply tools to an agent. In Claude Managed Agents on Amazon Bedrock, an agent reaches an MCP server through an Amazon Bedrock AgentCore gateway. The connections are declared in `mcp_servers`, an optional field of the beta endpoint `POST /anthropic/v1/agents`, whose required fields are `execution_identity`, `model` and `name`.

The following fragment declares two servers:

```json
{
  "mcp_servers": [
    {
      "type": "aws_agentcore_gateway",
      "name": "tickets",
      "gateway_arn": "arn:aws:bedrock-agentcore:us-east-1:123456789012:gateway/tickets-abcde12345"
    },
    {
      "type": "aws_agentcore_gateway",
      "name": "wiki",
      "gateway_arn": "arn:aws:bedrock-agentcore:us-east-1:123456789012:gateway/wiki-fghij67890"
    }
  ]
}
```

Each entry has three fields. The `type` is `aws_agentcore_gateway`, `gateway_arn` identifies the gateway, and `name` is a label of 1 to 255 characters.

Two kinds of uniqueness apply. Names cannot repeat within the array, and no two servers of the same agent can point at the same gateway. Registering one gateway twice under different names is therefore not a valid configuration.

The fragment is not sufficient alone. An `mcp_toolset` is the entry in the agent's `tools` array that configures tools from an MCP server, and it refers to the server by `name`. Both `tickets` and `wiki` need such a reference, because a server that no `mcp_toolset` references is rejected. When you remove a toolset from a request body, remove its server as well.

An agent can list up to 20 servers. Sending null for `mcp_servers` has the same effect as sending an empty array.